**How to turn on US-only inference in Claude Enterprise**

US-only inference is a Claude Enterprise setting that keeps inference, the running of the model to produce a response, in the US. It is generally available and off by default, so it takes effect only once it has been switched on.

1. **Check the plan.** The self-serve switch is for Claude Enterprise organizations on usage-based plans, which can enable it themselves.

2. **Check the organization's history.** Two situations call for a conversation first: the contract includes US-only terms, or the organization previously opted out of global routing. In either case, Anthropic advises contacting the account team to confirm settings and pricing before making changes.

3. **Work out the cost.** While the setting is on, usage on Claude Opus 4.6, Claude Sonnet 4.6, and later models is billed at 1.1x standard API rates. To estimate the effect, take usage on those models at standard API rates and multiply it by 1.1. As an illustration, usage on Claude Sonnet 4.6 that comes to $1,000 at standard API rates is billed at $1,100 with the setting on, and $5,000 of Claude Opus 4.6 usage at standard API rates becomes $5,500.

4. **Flip the switch.** Go to Organization settings > Data and privacy > US-only inference and turn it on.